Tools in Claude Desktop's local Code sessions became able to reach certain GitHub hosts without the proxy in version 6.28899.2, released 2026-11-19. A host qualifies when the organization's proxy script returns `DIRECT` for it, and a `DIRECT` answer for the whole set extends the bypass to all `github.com` subdomains. Sessions on the Claude API, and sessions managed by a Claude apps gateway, are excluded. The script is the one set in `egressProxyPacUrl`, whose help text lists the GitHub hosts concerned.